**Q: It's been a while since I touched Zoom's web Meeting SDK. As I remember it, the npm one is promise-based and the CDN one uses callbacks. Have I got that right?**

Yes, that matches the Meeting SDK triage intake in the partner-built Zoom plugin for Claude. On the web, the Zoom Meeting SDK has two views. Client View is the CDN option, and it uses `ZoomMtg.*` with callbacks. Component View is the npm option, and it uses `ZoomMtgEmbedded.createClient()` with promises. Those names help when reading a developer's code: calls on `ZoomMtg` belong to Client View, and a call to `ZoomMtgEmbedded.createClient()` belongs to Component View.